During a support call, Owen is logged into a bare server with only a shell. He wants a quick look at one tunnel's CA certificate record without installing a library or writing a program.

A single curl command against the Get Tunnel Certificate endpoint of the Claude Tunnels API is enough. Owen sets `TUNNEL_ID` to the tunnel's `tnl_...` ID, `CERTIFICATE_ID` to the certificate's `tcrt_...` ID and `ANTHROPIC_API_KEY` to his key, then runs:

```bash
curl https://api.anthropic.com/v1/tunnels/$TUNNEL_ID/certificates/$CERTIFICATE_ID \
    -H 'anthropic-version: 2026-10-21' \
    -H 'anthropic-beta: mcp-tunnels-2026-06-22' \
    -H "Authorization: Bearer $ANTHROPIC_API_KEY"
```

The key travels as a bearer token in the `Authorization` header. The `anthropic-beta` line is mandatory, since the Tunnels API is in research preview and requires it; the API may also change without a deprecation period. A 200 response prints the certificate as JSON, with `type` set to `"tunnel_certificate"`.